File resources and session outputs are the two halves of file exchange in Claude Managed Agents (beta), and both rely on the Files API. File resources go from host to agent: reference data is uploaded, attached to the session, and mounted under `/mnt/session/uploads/`. Session outputs go from agent to host: artifacts written to `/mnt/session/outputs/` are captured for listing and download. Together they form a bidirectional file bridge. Self-hosted sandboxes have no `/mnt/session/outputs/`, and resource mounting behaves differently there.